**In-app AWS sign-in (`inferenceBedrockSso*`)**

In-app AWS sign-in is an authentication approach for Claude Desktop on 3P with Amazon Bedrock in which users sign in through the organization's own AWS IAM Identity Center instance. It requires no per-device preparation. The administrator distributes the four `inferenceBedrockSso*` keys in the managed configuration. At runtime the app registers an OIDC (OpenID Connect) client dynamically with Identity Center, so the administrator doesn't create a client ID or distribute one.